**I read a lot of preprints. With Anthropic's PDF Viewer plugin, I assume I can paste any paper's landing page, whether it's arXiv, bioRxiv or Zenodo, and it will find the PDF?**

That holds only for arXiv, where `/abs/` URLs auto-convert to PDF. For bioRxiv, Zenodo, OSF and similar sites, you must give the PDF link itself, not the landing page. The PDF Viewer plugin, in Anthropic's anthropics/knowledge-work-plugins repository, supports three kinds of PDF source: local files, given as file paths in your working directory; arXiv; and any direct HTTPS PDF URL. Remote PDFs require internet access.